Rafael built a one-click button for a catering company's inbox and tried it on a single tidy sample message. A teammate who wants to reuse it can't tell what to put in its fields.

Both gaps match recommendations in the Actions Specification (v2) of the email-agent demo, found in the anthropics/claude-agent-sdk-demos repository. Each action template exports a `handler`, the async function that executes the action, and a `config` containing a `parameterSchema`, the JSON schema for its parameters. Handlers should be tested thoroughly with edge cases and real user data, and parameter schemas should be documented clearly with examples.

Rafael runs his handler against the caterer's actual emails and odd inputs, then adds examples to the TypeScript schema:

```typescript
parameterSchema: {
  type: "object",
  properties: {
    recipient: { type: "string", description: "Email recipient, e.g. vendor@acme.com" },
    subject: { type: "string", description: "Email subject, e.g. Payment Reminder" }
  },
  required: ["recipient"]
}
```